**We're going with JIT only for Claude Enterprise. Our directory groups will come across when people first log in, won't they?**

They won't. Just-in-time (JIT) provisioning creates a member the first time that person signs in, but with JIT alone, groups don't sync from your directory. Your admins create the groups in Claude Enterprise and maintain them by hand, which includes updating membership when someone changes teams.

If you want group memberships to come from the directory, use directory sync (SCIM), which pushes members and their group memberships ahead of time. The provisioning path changes who does the upkeep. Deciding what pattern your groups follow is the same decision under either JIT or SCIM.